The developer of a freight-tracking assistant keeps a lookup table of model names per cloud. She has spent twenty minutes hunting for a dated version of the Claude Opus 5.6 name to pin, plus a shorter nickname for development builds.

Neither exists. `claude-opus-5-6` is a fixed model ID: it carries no date suffix and has no separate alias, so one string serves both purposes. The same ID applies on these platforms:

| Platform | Claude Opus 5.6 ID |
| --- | --- |
| Claude API | `claude-opus-5-6` |
| Claude Platform on AWS | `claude-opus-5-6` |
| Claude Models on Google Cloud (Anthropic managed) | `claude-opus-5-6` |
| Claude Models on Google Cloud (Google managed) | `claude-opus-5-6` |
| Microsoft Foundry | `claude-opus-5-6` |

Her table needs a different string for Amazon Bedrock's `bedrock-runtime` endpoint, which uses `global.anthropic.claude-opus-5-6`. On Microsoft Foundry, requests send the name of a Claude Opus 5.6 deployment as the model ID.